The `429 Too Many Requests` error on Claude in Microsoft Foundry means the rate limit has been exceeded, and it has two remedies. One belongs in the application: implement retry logic with exponential backoff, which lengthens the wait between successive attempts. The other is a request to Azure: consider asking for a rate limit increase through the Azure portal or Azure support.